**Microsoft Foundry client and `middleware:` in the Anthropic Ruby SDK**

The Microsoft Foundry client joined the Anthropic Ruby SDK in version 2.5.0, released on 2026-11-04. A few days later, version 2.7.0 (2026-11-09) changed two other cloud clients: the AWS client and the Bedrock Mantle client began accepting the `middleware:` argument. A Ruby project therefore needs at least 2.5.0 for the Foundry client and at least 2.7.0 to pass `middleware:` to either of those two clients.